**Running the authentication tests before the code exists**

A test run in which every test fails, with an ImportError or a similar error, is the intended result early in Anthropic's worked example of test-driven development with Claude Code. The failure happens because the implementation doesn't exist yet, while the test file already contains this line:

```python
from auth_system import AuthSystem, User, AuthenticationError, ValidationError
```

The command that produces the failing run is `pytest tests/test_auth_system.py -v`. It is Step 2 of the user authentication example in Chapter 08, the appendix of "Scaling agentic coding across your organization".